**Loading a project's CLAUDE.md, skills and hooks into an Agent SDK agent**

An agent built with the Claude Agent SDK can pick up the CLAUDE.md, skills and hooks of the directory it runs in, so that it follows the project's conventions. One option controls this, and the value to pass is a list containing `"project"`. The option is `settingSources` in TypeScript and `setting_sources` in Python.

```typescript
import { query } from "@anthropic-ai/claude-agent-sdk";

for await (const message of query({
  prompt: "Find and fix the bug causing test failures in the auth module",
  options: {
    settingSources: ["project"]
  }
})) {
  if (message.type === "result") {
    console.log(message.subtype);
  }
}
```